Links in a Zoom Virtual Agent integration can end up in two places. Trusted ones should open within the app, whereas external ones go to the system browser in cases where policy requires that. The `target="_blank"` attribute and `window.open` both call for explicit handling. These rules make up the URL navigation governance scenario in the virtual-agent skill of the Zoom plugin, a partner-built plugin for Claude hosted in the anthropics/knowledge-work-plugins GitHub repository.